**I'm estimating engineering work for Access Transparency. Should I budget for a new client, new secrets, new exports?**

If your organization already uses the Compliance API, leave those out of the estimate. Access Transparency, the record of human access to your covered content by Anthropic personnel, delivers its `anthropic_access` activities on the Activity Feed you already read, under your existing Compliance Access Key. It needs no new endpoint and no new credentials, and your current audit, export and SIEM integrations for the Compliance API still apply.

The exception is an organization whose Compliance API is off. In that case, add a first step: turn the Compliance API on and create a key.